A 3D printing shop's quoting agent stalls whenever it asks the slicing software for a print-time estimate, because the whole conversation waits on that one slow job. Async tools on Claude Platform address this: the developer answers the slow tool call right away and sends its result later.

Support depends on the model, and the Models API reports it as `async_tools` in each model's `capabilities` object. If `async_tools.supported` is `false`, a request returns a 400 error when it has either the `wait_20261101` tool or a `tool_result` block with `status: "running"`. For those models the shop keeps waiting for the finished estimate.

A `true` value doesn't rule out rejection. The API can still refuse such a request, for example when the call can't be async or when the organization has HIPAA readiness enabled.